`auth`, `mcp_server_connection`, and `plugin_installed` are three Claude Code OpenTelemetry events used in security detection rules. `auth` records the `/login` and `/logout` commands with `action`, `success`, and `error_category`. `mcp_server_connection` records a Model Context Protocol (MCP) server connect or failure with `status`, `server_name`, `is_plugin`, and `error_code`; it omits `server_name` unless `OTEL_LOG_TOOL_DETAILS` is set. `plugin_installed` records a plugin install and its source with `plugin.name`, `marketplace.name`, and `marketplace.is_official`.